# A conversation about two ways to ask Claude Sonnet 5.5 for JSON

**Mira:** Our shipping tool asks Claude Sonnet 5.5 on the Claude API which discount rule applies to an order, and we want JSON back. Should I describe the format in the prompt?

**Tomas:** Use structured outputs if they're available to you. The response text is then JSON that matches your schema, so you have nothing to parse.

**Mira:** Is there a catch?

**Tomas:** The text holds only the JSON, so the model's thinking is the one place left for working. Applying a rule takes a few steps, like totaling figures from a document or ranking items. On those tasks Claude Sonnet 5.5 often answers without thinking first, particularly at `low` and `medium` effort, and when it skips thinking it can be less accurate.

**Mira:** One of our code paths can't use structured outputs. What happens there?

**Tomas:** You request JSON in the prompt. The model then often reasons in the visible text and finishes with the JSON. The answer in it is usually right. What breaks is a parser that expects the entire response to be JSON.

**Mira:** Can I get the prose out of the reply?

**Tomas:** Consider `xhigh` effort with adaptive thinking. Effort controls how much the model thinks, and at `xhigh` Claude Sonnet 5.5 works the problem out in its thinking and nearly always returns the JSON alone.

**Mira:** That sounds expensive.

**Tomas:** For prompt-requested JSON, total output tokens stay about where they are at `high`. The working leaves the response text and shows up in the thinking.

**Mira:** You said "nearly always."

**Tomas:** Yes, so on that path I'd keep a parser that can find the last JSON value in a reply with prose around it.